**Building the install inventory for an MCP tunnel's CA comparison**

After setup passes on a Claude Enterprise MCP tunnel, each setup token is retired in three steps: an Owner revokes it, the operator prints every install's certificate authority (CA) fingerprint, and the Owner holds those fingerprints against **Certificates** on the tunnel's page. Revocation alone leaves in place any CA that the token added, so the last step is needed. A tunnel that never had a setup token skips all three.

The comparison depends on a complete list of installs. These rules decide what goes on it.

| Situation | Treatment |
| --- | --- |
| Running Helm install | Print with its own install name and cluster context. |
| Running Docker Compose install | Print from its own deployment directory. |
| Stopped install | Include it. |
| Two installs on one cluster or host | Include both, each printed separately. |
| Added host | It uses the CA of its first host. |
| Forward proxy that intercepts TLS | Don't expect its CA among the fingerprints. |

Imagine a tunnel with two Helm installs in one cluster and a stopped Docker Compose install. An operator who prints only the familiar Helm install would miss two installs, and their CAs could look unexplained on the tunnel's page.

When the list is complete and nobody can account for a CA, escalation has two stages. The operator and an Owner first follow the procedure to revoke an unused certificate, whose opening check excludes an old CA that some install still serves. A CA that remains a mystery after that check also triggers the response to a compromised MCP tunnel. That response applies even when the Owner has already revoked the CA.